**Claude Duet: a proactive agent for work**

Claude Duet is an app from Anthropic built for busy professionals. The idea behind it is the proactive agent: in Claude Duet, Claude comes to the user first. Anthropic describes the result in two parts. Claude knows what needs the user, and it keeps work moving without constant prompting.

Three elements give shape to a day with the app. There is a morning brief, there is a Tasks tab, and there is one continuous message thread. Anthropic describes a day with Claude Duet as running from the morning brief and the Tasks tab through to that thread.

Anthropic pairs the proactive behavior with three means of control that belong to the user: decision cards, standing rules and browser handoff. These are the features through which a person stays in control of an agent that makes the first move.

The app had a research preview, and by Anthropic's account it has evolved since then along three lines. Follow-through is better. Check-ins and suggested tasks are smarter. Integration across Claude products is deeper. These three improvements are Anthropic's own characterization of how Claude Duet changed after the preview.